# Lesson: keeping a local record in step with the Claude Tag API

A tool that stores channel, workspace and credential IDs from the Claude Tag API (beta, Claude Enterprise organizations only) holds a copy that can go stale. Four situations call for checking the API's state before updating the record.

**An ID stops resolving.** A `404` on a stored channel or workspace ID means that the resource was removed or got another ID. Find the workspace in your list of workspaces, or find the channel by Slack's own IDs. When listing workspaces fails as well, leave the record alone, because the ID might still be valid.

**A person replaces a secret.** A credential in a Claude Tag Bundle gets another ID when someone replaces its secret in claude.ai. The old ID then returns `404` although the credential still exists. List the Bundle's credentials and match on name and hosts.

**Another writer interferes.** A `409` with no error code says that something else changed or removed the resource while your request ran. Read it again, and resend the change if you still need it. The status won't warn you about a change that finished between your read and your write.

**A write ends in `503`.** The response doesn't say whether the change was stored. The resend often tells you:

| Request | Result of the resend | What to record |
| --- | --- | --- |
| Add a credential | `credential_already_exists` | The first request was stored |
| Add a domain entry | `domain_already_exists` | The first request was stored |
| `DELETE` | `404` | The resource is already gone |

For a credential `DELETE`, record the removal only after the name-and-hosts lookup shows that the ID didn't change. A setup request's `503` has no error code, and the channel might already be set up.